In ordinary tool use on the Claude Messages API, the slowest call sets the pace for a whole turn, because Claude receives none of that turn's results before it returns. A quick tool called alongside a minutes-long build is stuck behind the build. If the application instead answers the build right away as still running, Claude is free to use other tools, keep the user informed, and reply when the user writes again. Async tools is the name of this arrangement.